# Reference card: which Claude API tool entries carry a `name`

In a Claude API request, the `tools` array lists the tools Claude may use. Anthropic-provided tools are declared with a `type` string, and the entries in the common agent patterns come in two shapes.

**Entries with `type` and `name`**

| Tool | `type` | `name` | Common use |
|---|---|---|---|
| Web search | `web_search_20260209` | `web_search` | Half of the research agent and of cite-then-fetch |
| Code execution | `code_execution_20260521` | `code_execution` | Paired with web search in a research agent |
| Web fetch | `web_fetch_20260209` | `web_fetch` | Paired with web search for cite-then-fetch |
| Text editor | `text_editor_20250728` | `str_replace_based_edit_tool` | Reading and modifying files |
| Bash | `bash_20250124` | `bash` | Running tests and build commands |
| Memory | `memory_20250818` | `memory` | Keeping state across conversations |

Two rows deserve a closer look. The text editor's name is `str_replace_based_edit_tool`, which does not resemble its type. Together with bash, it supports the standard development loop: inspect the code, edit, run the tests, repeat. Memory goes into the same array as any other tools, and those tools behave exactly as they did without it while continuing to do the work.

**Entries with `type` only**

```json
{ "type": "computer_toolset_20260801" }
```

```json
{ "type": "browser_toolset_20260801" }
```

The computer use and browser use toolsets take no `name`. Each accepts a `configs` field, which turns off individual actions in the computer toolset and individual member tools in the browser toolset. The computer entry also has no display dimensions to fill in, because coordinates are given in the pixel space of the screenshots your application sends back.